Turning on HIPAA readiness calls for a conversation with the Anthropic account team first if the company already uses EFS on Claude Models on Google Cloud (Google managed) or Amazon Bedrock. The reason is a chain of two conditions. HIPAA readiness depends on a Business Associate Agreement (BAA) with Anthropic, and a company with a BAA currently can't get EFS, the Enterprise Frontier Safeguards beta, on those two platforms.